Before pointing a question-answering tool at his nonprofit's real records, Omar wants a small practice dataset with related tables, so he can see queries that combine them.

The Claude Cookbook guide "Text to SQL with Claude" (published September 23, 2024), which uses Claude to convert natural language into SQL, provides one. Its Python setup uses a test SQLite database at `data/data.db` with two tables:

```sql
CREATE TABLE IF NOT EXISTS departments (
    id INTEGER PRIMARY KEY,
    name TEXT NOT NULL,
    location TEXT
);
CREATE TABLE IF NOT EXISTS employees (
    id INTEGER PRIMARY KEY,
    name TEXT NOT NULL,
    age INTEGER,
    department_id INTEGER,
    salary REAL,
    hire_date DATE,
    FOREIGN KEY (department_id) REFERENCES departments (id)
);
```

The foreign key links each employee's `department_id` to an `id` in `departments`, which ties staff rows to a department's name and location. The same database is used throughout the guide.